Terminal or browser, either works for turning on the services that Claude Models on Google Cloud (Anthropic managed) needs. Browser users have the Claude page and **APIs & Services** in the Google Cloud console. Terminal users should know one failure: the Marketplace service may not be found, and the fix is to switch to the account that completed the Marketplace purchase or to ask the Anthropic account representative. The command is `gcloud services enable`, with your own project ID replacing `my-project-id`:

```bash
gcloud services enable claude.googleapis.com \
  anthropic-managed-claude.cloudpartnerservices.goog \
  --project=my-project-id
```